**Agent tool execution flow**

The Agent tool of the Claude Agent SDK (named `Task` before claude-agent-sdk 0.2) runs a subagent, an agent with its own instructions and tools, after the main agent calls it. It executes the subagent in a separate context, meaning the subagent has its own conversation history. It then returns the results to the main agent, which continues processing. In the Claude Cookbook's Python example, the financial-analyst subagent does the hiring analysis in its own context, and its results go back to the chief of staff agent.